**Q: The Handlebars expression in my Celigo file path is misbehaving. I believe the Celigo plugin for Claude can debug an existing expression as well as write a new one. True?**

True. The `/celigo-handlebars` slash command in the Celigo plugin, listed in the Claude marketplace, either authors or debugs a Celigo Handlebars expression, and it does so using the helper catalog. A file path is one of six expression types that the command names. The full list is mapping, HTTP body, SQL, URI, filter, or file path.